**Safety Case and Transcript storage**

**Safety Case and Transcript storage** is a setting on a workspace's Data retention page in the Claude Console. On Claude Platform, it sends the workspace's Transcripts and Safety Cases to your own bucket under Enterprise Frontier Safeguards (EFS), which is in beta. Select the same bucket here and under **Sealed Safety Data storage**. If the two selections differ, the bucket might not receive Transcripts and Safety Cases, even when the save succeeds.